**`agent = { agent = { ... } }` on `anthropic_beta_deployment`**

This nested argument tells an Anthropic Terraform provider deployment which agent it uses. `id` names the agent, and `version` is optional.

```hcl
agent = {
  agent = {
    id      = anthropic_beta_agent.reporter.id
    version = anthropic_beta_agent.reporter.version
  }
}
```

Because `version` points at the agent's own attribute, which increases with each apply that changes the agent, that same apply moves the deployment to the new version. Drop the `version` line, and the deployment remains where it is when the agent gets a new version.